**How to set up and use the Sonatype Guide plugin with Claude Code**

Sonatype Guide is a Claude marketplace plugin that checks open-source dependencies using Sonatype's data. Getting it running takes three steps before the first question.

1. Install the Sonatype Guide plugin.
2. Get an API token from guide.sonatype.com. The plugin authenticates with this token.
3. Set the token in the environment variable named `SONATYPE_GUIDE_TOKEN`.

The token matters because the plugin talks to an MCP server that Sonatype hosts. MCP is the protocol through which Claude Code connects to such servers, and this one gives access to Sonatype's database of software components.

Once the plugin is installed and the token is set, the work is done by prompting. The marketplace listing suggests trying these:

- "What vulnerabilities exist in log4j 2.14.0?"
- "Scan my package.json for vulnerable dependencies"
- "What's the most secure version of lodash?"
- "Evaluate the quality and licensing of this npm package"

The first prompt asks about one specific release of one library, while the second covers the dependencies declared in a project file. The third asks for a version recommendation, and the fourth asks for an assessment of a single package on quality and licensing.